**Three matches per keyword, with their stored text**

For every keyword Claude generates, the retrieval-augmented generation notebook for Pinecone in the Claude Cookbook keeps the 3 closest products and also fetches the metadata saved alongside them. That notebook is in Python, dates from February 18, 2024, and targets claude-2.1. Its earlier search on the user's whole question asked for 5 matches, while the per-keyword searches ask for 3 each. Both the count and the metadata are controlled by arguments to `index.query`: `top_k=3` and `include_metadata=True`.

```python
query_embed = vo.embed([keyword], model="voyage-2", input_type="query")
search_results = index.query(vector=query_embed.embeddings, top_k=3, include_metadata=True)
```